**Q: I'm new to the PaidSync plugin for Claude and not sure where a general question about my ads should go. Is there some kind of entry point, and which ad platforms does it handle?**

There is: the skill named `paidsync`, which is the plugin's start-here guide. It is the starting point for any question about your own paid ads or ad accounts. The platforms it covers include Google Ads, Meta (meaning Facebook and Instagram), LinkedIn, TikTok, Microsoft Advertising, Snapchat, Reddit, Pinterest and X. It is one of eleven skills in the PaidSync plugin, and the others handle narrower jobs such as budget pacing, campaign checks and Meta audits.